What keeps one customer's requests out of another customer's workspace when each customer has their own? For Claude Models on Google Cloud (Anthropic managed), it is the application, which must send the correct workspace ID. For Claude Platform on AWS, every identity and access management (IAM) principal can be confined to a single customer's workspace, with the limits that Console sessions are organization-wide and certain Claude Console pages skip IAM checks. The tool for that confinement is a policy naming the workspace's Amazon Resource Name (ARN).